# Comparison: the `system` field and the `system.message` event

An agent in Claude Managed Agents (beta) can receive system-level text in two ways, and the two are easy to confuse because both carry the word "system." One belongs to the agent definition. The other is an event that your application sends to a session, the running conversation between your application and the agent.

| Question | `system` field | `system.message` event |
|---|---|---|
| Where do you put it? | On the agent definition | In an event sent to a session |
| What does it do? | Sets the top-level system prompt | Adds privileged system-level context |
| How does it relate to the other? | It stays in place when system messages arrive | It is appended as a `role: "system"` turn |

The field's spelling depends on the language. It is `system` by default, `System` in C# and Go, and `system_` in Ruby.

The event exists for guidance that changes while a session is under way. Typical cases are a different persona, revised constraints, or context that the application fetched at runtime. It requires a model that supports `system.message`, so confirm support for the agent's model before you depend on it.

Consider a documentation agent whose `system` field describes a house style. Halfway through a session, the application learns that the remaining pages target beginners, and it sends that fact as a `system.message`. The server appends the content to the session's system context and leaves the house-style prompt as it was. The added context applies to the turn that the event accompanies and to all subsequent turns, so the application doesn't have to repeat the note about beginners with each later request.